Customers of Priya's bicycle repair shop tell her that when they ask Claude about her services, it doesn't pull anything from her website. Looking through robots.txt, the file of crawling directives for her site, she finds lines left by a former web contractor:

```
User-agent: Claude-User
Disallow: /
```

Claude-User is the agent that Claude may use to access websites when individuals ask it questions. It lets site owners control whether their site can be reached through these user-initiated requests. With Claude-User disabled, Anthropic's system is prevented from retrieving the site's content in response to a user query, and the site's visibility for user-directed web search may drop. Because Priya wants those customers to find her, she removes the rule. Collection for model training is handled by a different robot, ClaudeBot, which she can restrict separately.